A small data-analytics vendor reorganized, and nobody inherited the job of watching an end customer's S3 bucket, which the vendor holds. Files have piled up under `review-cases/`, and the contact details for the former owner are stale. A new engineer asks what is at stake.

Those files are Safety Cases: reports of possible misuse that Enterprise Frontier Safeguards (EFS) delivers for Claude traffic on Amazon Bedrock. Each expects a response within 7 calendar days of arriving. When an end customer's cases get no answer and Anthropic is unable to reach the platform, that end customer might lose access to the models that EFS covers.

If access has already been lost, the vendor contacts its Anthropic account team to ask for it back. To avoid a repeat, the engineer sets up S3 event notifications for `review-cases/` and `review-notices/` so that new cases get noticed.